A podcast transcription service summarizes thousands of episodes with Claude through Google Cloud. Checking the project's audit trail, the developer finds entries about an encryption key but none for the summaries or the overnight batches, and suspects logging is broken.

Logging is behaving as designed. In Cloud Audit Logs, every API route of Claude Models on Google Cloud (Anthropic managed) is assigned to one of two log types:

- **Admin Activity logs** are always on. They take in the encryption key routes and some other organization-level routes.
- **Data Access logs** start out off. They take in most routes: messages, batches, files, skills, models, and Claude Managed Agents resources such as credential vaults, among others.

The summaries and batches belong to the second type, which explains their absence. Enabling Data Access logs for `claude.googleapis.com` in the project's audit log settings starts recording them.